A long Claude response can be cut short by the `max_tokens` limit or by the server timeout before the turn is finished. A developer who wants to pick that turn up again can enable Resumable Messages, a beta option of the Claude Messages API whose header is `resumption-2026-10-08`. The paused response keeps its finished blocks in `content` and supplies a token for resuming when one is available. Supported models include `claude-opus-5-6`, `claude-sonnet-5-6`, `claude-haiku-5-5`, `claude-fable-5-2` and `claude-opus-4-8`. Through Amazon Bedrock's `bedrock-runtime`, the beta works with InvokeModel only, not with Converse.